Writing `false` in one settings file does not force Claude Code to show its confirmation dialog before `bypassPermissions` mode. For `skipDangerousModePermissionPrompt`, `false` behaves like the unset default: you get the dialog unless another eligible file says `true`. Eligible files are user, local, and managed settings, plus anything passed through `--settings`. A background session looks only at user and managed settings, and a repository that is untrusted has no power to skip the dialog on your behalf.